A nurse signed up for Claude with Apple masking her real email address. Now she wants to use the same account on a desktop computer and isn't sure what to type in the login field.

An account created with Apple's Hide My Email is reached through its @privaterelay.appleid.com address. She enters that address on Claude, Claude Desktop or Claude Mobile and clicks "Continue with email." A secure login link goes to the relay address, and Apple forwards it to the inbox set in her Hide My Email settings. She clicks the "Sign in with Claude.ai" link in that email to log in.

If the message doesn't appear, she checks that forwarding is on and that it goes to an inbox she can open.